**Which page type a list call returns in Go**

List results in Anthropic's Go SDK do not all share one wrapper, which matters when declaring a variable or function signature. Listing beta agents, telemetry destinations, a destination's workspaces or Academy enrollments gives `*pagination.PageCursor[...]`. Listing beta models or beta message batches gives `*pagination.Page[...]` instead.

```go
client.Beta.Models.List                                   // *pagination.Page[anthropic.BetaModelInfo]
client.Beta.Messages.Batches.List                         // *pagination.Page[anthropic.BetaMessageBatch]
client.Beta.Agents.List                                   // *pagination.PageCursor[anthropic.BetaManagedAgentsAgent]
client.Organization.TelemetryDestinations.List            // *pagination.PageCursor[anthropic.TelemetryDestination]
client.Organization.TelemetryDestinations.Workspaces.List // *pagination.PageCursor[anthropic.TelemetryDestinationWorkspace]
client.Organization.Academy.Enrollments.List              // *pagination.PageCursor[anthropic.AcademyEnrollment]
```